**Q: I registered an API token for my collector on a Claude API telemetry destination and lost my copy. I figured I could read it back from the destination. Where is it?**

You can't retrieve it. Header values on a telemetry destination are write-only: the Claude API never returns them, and reads show only `header_names`, the list of registered names. Keep your own copy of any secret you register.

The values come from the `headers` parameter, a map of request headers that the API sends with every delivery, typically the collector's authentication header. With the beta endpoint `POST /v1/organizations/telemetry_destinations`:

```json
{
  "endpoint_url": "https://gateway.example.com",
  "workspaces": {"type": "all"},
  "headers": {"authorization": "YOUR_COLLECTOR_CREDENTIAL"}
}
```

The returned object lists `authorization` in `header_names` and omits the credential.